The spend-by-kind-of-work split on the Claude Tag analytics page (`claude.ai/analytics/claude-tag`) sorts Slack channel spend into Engaged, Proactive, Scheduled and Monitoring. It doesn't include one-to-one DMs from members who have connected a Claude account. Those DMs bill to the sender's own seat instead of the organization's usage balance, which is why none of the four categories counts them.